Lucia, a data analyst, turned off automatic continue in Claude Code weeks ago. Tonight she has hit her claude.ai usage limit with a long report half built, and for once she would like the work to resume at the reset without her.

She can start the wait herself in Claude Code v2.1.234 or later. Whenever automatic continue is off, or Claude Code doesn't start the wait on its own (for example, when the reset is more than 24 hours away), it opens the usage-limit options menu once per reset window when you hit a limit at your own terminal. Lucia picks the row that starts **Wait here, then continue automatically** and leaves the session open.

Remote Control and agent team teammate sessions differ. There, a person at that terminal has to run `/rate-limit-options` to open the menu.